Container logs once filled the small disk behind a laundromat's machine-status app, and since then its owner has relied on cron jobs that trim logs and relaunch dead containers. She is about to extend them to a new tunnel deployment.

Before doing so, she should read what the reference Docker Compose file for MCP tunnels on Claude Platform (research preview) already sets. Two services carry an identical block: `cloudflared`, which runs the tunnel, and `mcp-proxy`, the proxy that routes to her MCP server.

```yaml
restart: unless-stopped
stop_grace_period: 30s
logging:
  options:
    max-size: "10m"
    max-file: "3"
```

Restart policy, a 30-second stop grace period and log size limits are thus declared in the file itself. The `setup` provisioning service has none of these keys. The optional `hello-mcp` sample server has `restart: unless-stopped` but no logging options.